**Q: Most of our buyers are companies on Claude Team or Enterprise. Who among them actually sees the connector sign-up prompt?**

It depends on how the organization is set up. For the **Continue with Claude** dialog box, which is in beta:

- **Claude Enterprise:** people in the organization don't see it. Your connector's test page on claude.ai is the exception and can display it for Enterprise accounts.
- **Admin-managed sign-in:** it doesn't appear when an admin manages how members sign in to your connector.
- **Team:** the person who adds the connector for the whole organization doesn't see it, but members do when they first connect.

All of this assumes that Anthropic has already turned the dialog box on for your listing.